**Comparison: Customers and Builders in Claude Marketplace**

Anthropic's announcement that Claude Marketplace was available addressed two audiences: customers looking for offerings, and people who build on Claude and want to be found. Claude Marketplace puts three categories in one place, and the table shows what Anthropic stated about each category for each audience.

| Category | For customers | For those who build on Claude |
|---|---|---|
| Connectors and plugins | Available to choose from | List a connector or plugin built on MCP and Agent Skills |
| Claude-powered agents and products | Use a portion of committed Anthropic spend on them | Apply to list a Claude-powered product |
| Service partners | Found in the same place as the other two categories | Join the Claude Partner Network to appear as one |

The middle row links the two audiences through spending. On the customer side, part of a committed Anthropic spend can go toward agents and products from companies like CrowdStrike, Cursor, Harvey, and Snowflake. Anthropic offered those four names as examples, and it specified a portion of the committed spend. On the builder side, a company with a Claude-powered product reaches Claude Marketplace by applying for a listing.

The other two rows have their own entry paths. MCP and Agent Skills are what Anthropic names as the basis for a listed connector or plugin, while the Claude Partner Network is the group that a builder joins in order to be shown as a service partner.